**My Claude eval tasks were too vague, so I'm rewriting each as detailed numbered steps. More detail is always safer, right?**

Only up to a point, because a case's specification can fail in two directions. An under-specified case leaves something required unstated, such as an output, a filename or a format. That is the problem you are fixing, and you should state those requirements. An over-specified case has the opposite defect: the prompt is a step-by-step recipe, and the model has nothing left to decide. Detailed numbered steps risk landing there. When you review a case, check both things: whether everything the grader requires is stated, and whether the model still has decisions of its own to make.